# Troubleshooting tools in Claude Code cloud sessions

These entries cover Claude Code cloud sessions (Pro, Max, Ultra, and Team plans, plus Enterprise seats that include Claude Code), where Claude runs commands on a virtual machine for you.

### `node` is version 22, but the project needs 24

Both versions are installed, and 22 is the default. Put the Node.js 24 directory first on `PATH` in the same command that invokes `node`:

```bash
PATH=/opt/node24/bin:$PATH node --version
```

### Bun has trouble fetching packages

Bun is installed, but package fetching has known compatibility issues with the proxy. The session also has npm, yarn, and pnpm.

### You tried typing `/check-tools`

`check-tools` is a shell command on the session VM and not a slash command. Ask Claude to run it.

### `check-tools` shows no entry for Redis or PHP

The report covers most pre-installed tools, not all of them. For bun, Ruby, PHP, PostgreSQL, or Redis, request the tool's own version command, such as `psql --version` for PostgreSQL.

### The .NET SDK is missing

Toolchains outside the pre-installed list are absent even if the default network allowlist includes their package registries. Add the installation to the environment's setup script, which runs before Claude begins work.

### `gh pr` or `gh issue` is rejected

Those subcommands use GraphQL, which the GitHub proxy (the service that authenticates the session's GitHub requests) rejects. Running `gh auth login` isn't the missing step, because the pre-installed `gh` reads `GH_TOKEN` automatically. Claude's built-in GitHub tools can read issues and list pull requests. For anything they don't cover, ask Claude to use the REST API through `gh api`. Subcommands that rely on REST, `gh workflow list` among them, work as well.